**Tool search tool: scale and search scope**

Stable on Claude Platform, the tool search tool lets Claude 4.5 and later models handle catalogs of hundreds or thousands of tools. A tool definition describes one tool that Claude can call. Rather than receiving every definition in its context window up front, Claude queries the catalog, where tool names, tool descriptions, argument names and argument descriptions are all searchable. Only the definitions that the current request calls for are then loaded.